HistoPLUS, the agent currently powered by the Owkin connector, supports three kinds of research work according to Owkin's listing in the Claude marketplace. Researchers can use it to quantify distinct cell types, to analyze complex spatial tumor microenvironments, and to validate hypotheses through cohort-level survival analysis. The agent works from H&E slides in the TCGA database, which it transforms into granular, queryable insights.